**`force=True` on a held connection still throws**

*I assumed the force flag overrides everything. Also, this customer's access token has an hour left, so why won't the function just hand it over?*

The order of steps explains both. Inside the lock for that connection (the record tying a customer's Claude organization to your user profile), the Python `refresh_connection()` sample for Linked billing (Claude Platform OAuth, beta) begins like this:

```python
tokens = load_tokens(connection_id)
if tokens.on_hold:
    raise hold_error(connection_id, f"Reason: {tokens.hold_reason}.")
if not force and tokens.expires_at - time.time() > REFRESH_MARGIN_SECONDS:
    return tokens.access_token, tokens.expires_at
```

After that it builds the request, saves a held copy of the tokens, POSTs, and saves the new tokens. `on_hold` means the refresh token might have been used, and it is tested first. `force` only skips the 600-second early return, so a held connection raises `RefreshOnHoldError` however much time its access token has left.